**Q: I found the Claude Tag analytics page and wanted to lower a busy channel's budget from it, but I can't find a button. Am I missing a permission?**

You aren't missing one. The Claude Tag analytics page at `claude.ai/analytics/claude-tag` is read-only and has no controls for anyone. It is a reporting view that shows spend trends, projections, and per-channel reports, and it is open to anyone who can view the Analytics dashboard.

Use it to see where spending is heading or which channel accounts for the most. To change a limit, an admin goes to the usage page at `claude.ai/admin-settings/usage/claude-tag`, which holds the spend limits and is unavailable to organizations that bill through a reseller.